**Signed in, but one call is forbidden**

A crossword publisher adds a call to a different Claude API endpoint in its clue-checking service. The service still obtains its `sk-ant-oat01-...` token without error, yet the new call returns 403. The developer begins rechecking the identity provider's keys and claims.

Those checks have already passed. In Workload Identity Federation, a successful exchange at `POST /v1/oauth/token` mints a token carrying the OAuth scope granted by the matched federation rule. A 403 on a later Claude API request means that the minted token's scope does not grant access to that endpoint.

The setting to inspect is the rule's `oauth_scope`, which must cover the endpoint being called. The exchange response also includes a `scope` field, a string showing the scope that the rule granted, so logging it reveals what the token was given.